**Deleted an agent an hour ago and still no `deployment.archived` event. I thought removing the agent took its deployments down with it.**

Archiving and deleting an agent behave differently in Claude Managed Agents (beta). The `deployment.archived` webhook fires when a deployment is archived directly or because its agent was archived. Deleting the agent is a separate path, and the outcome depends on the deployment. A scheduled deployment is archived at its next scheduled run, so the event comes then and not at the moment of deletion. A deployment without a schedule is not archived automatically at all. If yours has no schedule and you want it archived, archive it directly.